Events from 2024 and 2025 lie beyond a training data range that ends in August 2023, and the Claude model with that end date is Claude Opus 3. Its knowledge cutoff is two years earlier than the August 2025 cutoff of Claude Opus 4.6. Answers from Claude Opus 3 about anything that happened after August 2023 may be inaccurate.